**Decision guide: a 500 or a 529 from the Claude API**

Both of these status codes are retryable, but they describe different conditions and offer different options when the first retries fail.

**The status is 500 (`api_error`).** The cause is either a temporary issue in Anthropic's service or a bug in API processing. Retry with exponential backoff, which means waiting longer after each failed attempt. When the error persists, look at status.anthropic.com.

**The status is 529 (`overloaded_error`).** The API is under high demand or has reached its service capacity. Exponential backoff is again the first step. If overload errors keep affecting your workload, three further measures are available:

- *Use a different model.* Haiku is often less loaded, so it is a reasonable fallback when the task allows it.
- *Spread requests over time.* This suits work without a tight deadline, such as an overnight job that would otherwise start all its calls at once.
- *Queue requests.* A queue holds pending work and releases it at a pace you control.

**Do you need to write the backoff yourself?** With an Anthropic SDK, the basic version is built in. The SDKs retry 5xx errors, a range that includes 500 and 529, as well as 429 rate-limit errors, with exponential backoff. By default `max_retries=2`, so a call is retried twice before the error surfaces. Model fallback, scheduling and queuing are decisions for your application, and they become relevant when errors outlast those automatic attempts.